To learn whether the current browser supports video, audio and screen share for an embedded Zoom meeting, a web app can read the `video`, `audio` and `screen` properties of a compatibility object:

```javascript
const compatibility = client.checkSystemRequirements();
console.log('Video supported:', compatibility.video);
console.log('Audio supported:', compatibility.audio);
console.log('Screen share supported:', compatibility.screen);
```

Here `client` is the meeting client of the Zoom Meeting SDK for Web. The Zoom plugin for Claude documents the method that returns this object, `checkSystemRequirements()`, in its web reference.